**Marking the end of static content in a Claude Code mod's prompt**

From Claude Code v2.1.292 on, a mod can split the `prompt` or `system` of `$.model.complete` into an array of `{ text }` blocks in order to mark where cached content ends. Before that version, an array in `system` is omitted from the request, and an array in `prompt` fails with an error whose ending is `takes { model, prompt } (host check)`. The marked block goes to the Claude API with `cache_control` attached. The mark itself, placed on the final unchanging block, is `cache: true`.

```javascript
prompt: [
  { text: RULES, cache: true }, // RULES: your own static string
  { text: e.args },             // differs on every call
],
```